**Q: Do I have to commit to one Claude model for my whole application? Some parts need to be snappy and others need real depth.**

You don't. Many teams use several Claude models for different parts of the same application. A common split across the three model families looks like this:

- Claude Haiku handles user-facing interactions where speed is crucial.
- Claude Sonnet handles the main business logic.
- Claude Opus handles complex tasks that require deeper reasoning.

Dividing the work this way lets you optimize each part of the application for its specific requirements while managing overall cost and performance. In your case, the snappy parts map to Haiku and the parts that need depth map to Opus.